**Comparison: `bedrock_entrypoint.py` and `claude_code.py`**

The dependency map of Anthropic's archived `riv2025-long-horizon-coding-agent-demo` repository, an autonomous coding agent shown at AWS re:Invent 2025, starts from two scripts. They draw on separate sets of modules in `src/`.

| Script | Module | What it uses |
|---|---|---|
| `bedrock_entrypoint.py` | `src/git_manager.py` | `GitManager`, `GitHubConfig` |
| `bedrock_entrypoint.py` | `src/github_integration.py` | `GitHubIssueManager` |
| `bedrock_entrypoint.py` | `src/cloudwatch_metrics.py` | `MetricsPublisher` |
| `claude_code.py` | `src/security.py` | `bash_security_hook`, `universal_path_security_hook`, `track_read_hook` |
| `claude_code.py` | `src/config.py` | all constants |
| `claude_code.py` | `src/token_tracker.py` | `TokenTracker` |
| `claude_code.py` | `src/logging_utils.py` | `LoggingManager` |
| `claude_code.py` | `src/session_manager.py` | `get_project_prompts_dir` |

One level down, the two sides differ. `src/git_manager.py` has no internal dependencies and needs only the standard library and boto3. `src/github_integration.py` is just as self-contained, using only PyGithub and the standard library. On the other side, `src/security.py` does depend on another project module, taking `ALLOWED_BASH_COMMANDS` and the `BLOCKED_*_PATTERNS` constants from `src/config.py`.

The two libraries behind the self-contained modules have broad roles in the project. `boto3` (>=1.28.0) makes every AWS API call, for CloudWatch, SSM, Secrets Manager and CloudFormation, while `PyGithub` (>=2.8.1) manages GitHub issues, labels, comments and reactions. The project also lists `bedrock-agentcore`, which supplies `BedrockAgentCoreApp` and `PingStatus` for the AWS Bedrock AgentCore runtime, and the global npm `aws-cdk` CLI that the agent runs for `cdk synth/test`.

AgentCore is not part of every run. Local runs started with `make launch-local` follow a different code path that does not use it. In AWS there is effectively one environment, `reinvent` (production), with no staging or dev tier.